**`inferenceCredentialHelperSilentRefreshEnabled` in Claude Desktop on 3P**

`inferenceCredentialHelperSilentRefreshEnabled` is a boolean key for Claude Desktop on 3P (third-party mode), named "Re-run helper for silent refresh" in the app and supported since version 1.10628.0. It defaults to true. While it is on, the app responds to a credential expiring mid-session by running the credential helper script again, recovering silently. Turn it off if the script cannot run without user input. The key is consent required, which means a value from a bootstrap server may need the user's approval.